**Claude Code's `rm` check on macOS, Linux and WSL**

The `rm` check added in Claude Code 2.1.347 refuses to `rm` three kinds of target: your home folder, the whole disk and a top-level system folder. It works on macOS, Linux and WSL, and it holds even when the `rm` is in a script. Two exceptions apply: the check is not active on self-hosted runners, and it is not active with a temporary config folder.